**Helm install of a Claude Enterprise MCP tunnel, named `tools-tunnel`. The stored ID is bad. What do I edit, and can I paste the commands unchanged?**

Change `tunnel.id` in your values to the ID that an Owner reads from the correct tunnel's page in claude.ai. If the domain is also wrong, change `tunnel.domain` too. Hold off on deploying either edit, since credentials for the correct tunnel come next where needed.

The commands need one substitution. By default, Helm commands in this procedure assume `values.yaml` and the name `mcp-tunnel`, unless a particular step says something different. Your install has another name, so put `tools-tunnel` wherever `mcp-tunnel` appears, in every step and command, including any related procedure the correction sends you to. For example, `kubectl -n mcp-tunnel` becomes `kubectl -n tools-tunnel`.